Midway through comparing latency changes on a Claude API workload, the plan may need more dollars or time than the user approved. It then returns for approval, showing what still fits and what would be dropped; if no one is there to answer, it is trimmed to fit and the report notes the cut. The amount in question, approved for the full plan or for a smaller one that lists its omissions, is the measured search's budget for measuring.